`anthropic_service_account` creates an identity on the Claude API and grants no abilities by itself. Those come from the account's workspace memberships and from the federation rules that target it. Its optional `organization_role` argument sets the account's role in the organization and defaults to `developer`. A token issued through a rule receives only what that role and the rule's `oauth_scope` both allow.